Suppose an MCP server named `docs` provides several skills to Claude Code and only its `pdf` skill should never run. Adding this rule to the `deny` permission rules blocks that one skill:

```text
Skill(docs:pdf)
```

When none of the server's skills should run, whether Claude loads them or a user types the command, the deny rule to add is this one, available in Claude Code v2.1.331 or later:

```text
Skill(mcp__docs__*)
```

Ordinary reads of the server's MCP resources keep working under both rules.